**Q: Aren't "auto_install" and "required" the same thing for Claude Desktop organization plugins? Both just install it for you.**

They match only at the start. For a plugin in the system-wide `org-plugins/` directory of Claude Desktop on 3P, either value of `installationPreference` in `.claude-plugin/plugin.json` installs the plugin automatically. The difference is what a user can do afterwards.

Under `"auto_install"`, a user can uninstall the plugin, and it stays uninstalled. Under `"required"`, Claude Desktop hides **Uninstall**, and if the user's copy is removed, the plugin reinstalls at the next sync, which occurs at launch or when a session starts.

Pick `"auto_install"` for a plugin that people start with and may opt out of, and `"required"` for one that every user has to keep.